"Will we have to rewrite this in Python to get the automatic loop?" asks the lead of a veterinary scheduling product. Its booking engine is a Ruby application, its reminder worker is written in Java, and both let Claude call functions such as looking up open appointment slots.

No rewrite is needed. The tool runner, the beta SDK feature that runs tools when Claude calls them and manages the conversation, ships in seven Anthropic SDKs: Python, TypeScript, C#, Go, Java, PHP, and Ruby. The booking engine can use the Ruby SDK's runner and the reminder worker can use the Java SDK's runner. In each language the steps match: define tools with that SDK's helpers, then use the tool runner to run them. The helper names vary by language; Python uses the `@beta_tool` decorator, while C# uses `BetaRunnableTool`.